**My understanding is that revoking a setup token on a Claude Enterprise MCP tunnel rolls back whatever was done with it. So why audit the certificates afterward?**

Because revoking doesn't undo that. For as long as a setup token remains unrevoked, whoever holds it can add a certificate authority (CA) to the tunnel or revoke one. A CA added during that time stays active after an Owner revokes the token.

That is the reason the leak response continues with a check. The engineer who runs the tunnel stack lists the CAs that should be there, and the Owner compares that list with **Certificates** on the tunnel's page in claude.ai. The comparison can reveal a certificate nobody recognizes, or show that your own CA was revoked.